A personal Claude account on a work email does not have to be closed when its owner joins a Team or Enterprise organization. The person can keep both the personal account and the organization account, or close the personal one. There is one exception to keeping both: it isn't an option if the organization has claimed their account. Anyone moving over should also know that not everything moves from the personal account to the organization.